`commit_count` is one of the code-change fields in `claude_code_metrics.core_metrics`, an object in the user activity data of the Claude Enterprise Analytics API. Its neighbors include `lines_of_code` (lines added and removed) and `pull_request_count`. For an organization that uses customer-managed encryption keys, Anthropic withholds some details from usage analytics to protect the organization's data. `commit_count` and `lines_of_code` can then be zero even though people used Claude Code, and `pull_request_count` can fall below the true number of pull requests. Such an organization should not measure Claude Code or Cowork use with these fields.